A long product manual is cached at the front of every request in an appliance-repair assistant running `claude-mythos-5-1`. The engineer expected a retry on a second model to show the manual being written to cache again, but the retry's entry shows cache reads. He wonders whether he must claim or enable something.

He is seeing fallback credit, and no action is needed. With server-side fallback, the Claude API beta feature (header `server-side-fallback-2026-07-01`) that retries a refused request on another model, the API applies this credit for you. It surfaces on the fallback attempt's entry in `usage.iterations` as cache reads (`cache_read_input_tokens`) in place of cache writes (`cache_creation_input_tokens`). Two limits matter for his forecast. The credit can be zero. And a turn served by sticky routing, which skips the first model on later turns that keep `fallbacks`, receives no credit at all.